# Decision guide: will the Enterprise Admin Console fit your Claude Desktop 3P connection?

With the Enterprise Admin Console, Anthropic hosts the Claude Desktop 3P configuration, and the app sends model requests to an inference provider that you choose. Check these cases before you commit to it.

**You want the Claude API as the provider.** The console doesn't offer it as an inference provider.

**You want Claude Platform on AWS or Claude Models on Google Cloud (Anthropic managed).** Both connections need Claude Desktop 19.9903.0 or later. They don't extend to two other products: Claude Code outside Claude Desktop doesn't use them, and the Claude for Microsoft 365 add-in can't connect through them.

**You reach your provider at a custom address.** The **Connection** page has **Gateway base URL**, **Bedrock base URL**, and **Vertex AI base URL** fields, and each takes an `https://` URL.

**You reach your provider through a proxy or tunnel on the device.** The same three fields accept `localhost`, `127.0.0.1`, or `[::1]`, over either `https://` or `http://`. Every device must have Claude Desktop 1.52386.0 or later. Choose this only if the proxy or tunnel runs on every device, since the app sends model requests to whatever program answers at that address.

**You depend on device-level settings.** Bootstrap keys aren't available in the console, and neither are settings that only make sense on the device, such as disabling claude.ai sign-in. The console also can't hold `modelCatalogEnabled`, `modelCatalogUrl`, `deploymentDisplaySubtitle`, or `deploymentLogo`.